**Tracking token usage of Claude Managed Agents sessions**

Usage from Claude Managed Agents sessions can be isolated in three ways: by the agent, by the deployment that started the session, or by the environment where it ran. The filters are, in that order, `agent_ids[]`, `deployment_ids[]` and `environment_ids[]`, and the values `agent_id`, `deployment_id` and `environment_id` in `group_by[]` split results along the same lines. They belong to the Claude API's beta Get Token Usage By Dimension endpoint.

```
GET /v1/organizations/analytics/usage?starting_at=2026-03-01T00:00:00Z&group_by[]=agent_id&group_by[]=environment_id
```